An operations lead at a research lab inherits a Zilliz Cloud setup from a colleague who has left. His list for the month is mixed: load a large batch of data, review who has access, confirm that copies exist for recovery, and watch how the system is running. He wants to know whether one tool covers all of it.

The Zilliz plugin, made by Zilliz and listed in the Claude plugin marketplace, is built for Zilliz Cloud management and contains 14 skills. According to its listing, they cover eight areas: cluster lifecycle, collection schema, vector search, index tuning, bulk import, RBAC (role-based access control), backups, and monitoring.

He can match his list against those areas. The data load falls under bulk import, the access review under RBAC, the recovery copies under backups, and the system watch under monitoring.